Two lawyers compare notes over lunch. One works in-house and has never been asked which client file a rule comparison belongs to. The other, at a firm, was asked exactly that, and neither knows why.

A setting explains the difference. The policy-diff skill, part of the regulatory-legal plugin in Anthropic's claude-for-legal repository, tells Claude to check `## Matter workspaces` in the practice-level CLAUDE.md. If `Enabled` is `✗`, which is the default for in-house users, the skill uses practice-level context and the matter machinery stays invisible. If workspaces are enabled and no matter is active, Claude is to ask: "Which matter is this for? Run `/regulatory-legal:matter-workspace switch <slug>` or say `practice-level`." The firm lawyer can answer by switching to a matter with that command or by saying `practice-level`.